**Which free Anthropic credits are no good for app-billed requests?** *A few of our users never bought credit and only have what came with a plan or a program.*

Those users may have nothing that can pay. Linked billing, the beta that charges Claude API usage in your app to the customer's organization, excludes some promotional credits, among them the monthly API credits that come with Claude Max, Ultra, and Team plans. Credits from Anthropic's partner, VC, and startup programs aren't eligible either. What works is credit bought in the Claude Console for the billed organization, or invoiced billing if that organization has it.